**Our organization has a Legacy ZDR arrangement with Anthropic. If our self-hosted Claude Managed Agents server calls the Claude API for inference, are those calls treated differently from our normal ones?**

They're treated the same. When the Claude API is the inference provider, meaning the service that answers the server's model calls, your organization's data retention agreement and settings with Anthropic govern what the server sends and what the model returns. A legacy zero data retention (Legacy ZDR) arrangement covers these calls just as it covers other Messages API calls.

Some models carry their own data retention requirement wherever they're offered, so check the models you use. Anthropic's standard retention is described in its [commercial data retention policy](https://privacy.claude.com/en/articles/7996866-how-long-do-you-store-my-organization-s-data).